Claude Tag replaces the existing Claude in Slack app. Anthropic said so in its announcement of June 23, 2026, which introduced Claude Tag in beta for Team and Enterprise customers as a way to tag @Claude in Slack channels and delegate work. That announcement also stated that admins could opt in to migrate within 30 days.